`reviewer.id` and `test_writer.id` are what tie a three-agent code-change team together in Claude Managed Agents (beta). With the Python SDK, each member comes from its own `client.beta.agents.create(...)` call: "Concurrency reviewer" and "Test writer" on `claude-sonnet-5-6`, and "Engineering lead" on `claude-opus-5-6`. The lead alone takes a `multiagent` argument, and it uses those two IDs to list the specialists it can delegate to. This sketch leaves out `description`, `system` and `tools`:

```python
reviewer = client.beta.agents.create(name="Concurrency reviewer", model="claude-sonnet-5-6")
test_writer = client.beta.agents.create(name="Test writer", model="claude-sonnet-5-6")
lead = client.beta.agents.create(
    name="Engineering lead",
    model="claude-opus-5-6",
    multiagent={"type": "multiagent_20261001",
                "subagents": {"type": "enabled", "predefined_agents": [reviewer.id, test_writer.id, {"type": "self"}],
                              "inline_agents": {"type": "disabled"}},
                "workflows": {"type": "enabled", "predefined_agents": [reviewer.id],
                              "inline_agents": {"type": "disabled"}}},
)
```